Project managers at a translation agency paste client briefs into a Java tool, which strips chatty sentences from Claude's reply with a regular expression to reach the language pair. The regex breaks whenever the wording shifts.

Structured outputs on the Claude API remove the need for that cleanup, because the response follows a JSON schema sent with the request. In the Claude Java SDK, a raw schema (a `JsonOutputFormat.Schema` value, named `schema` below) reaches the request through three nested builders. `JsonOutputFormat.builder()` takes the schema, `OutputConfig.builder()` takes that format, and `MessageCreateParams.builder()` takes the output config. The `AnthropicClient` comes from `AnthropicOkHttpClient.fromEnv()`.

```java
AnthropicClient client = AnthropicOkHttpClient.fromEnv();

OutputConfig outputConfig = OutputConfig.builder()
    .format(JsonOutputFormat.builder().schema(schema).build())
    .build();

MessageCreateParams createParams = MessageCreateParams.builder()
    .model(Model.CLAUDE_OPUS_5_6)
    .maxTokens(1024)
    .outputConfig(outputConfig)
    .addUserMessage("Extract the language pair: catalog, German into Portuguese.")
    .build();

client.messages().create(createParams);
```

Each object in the schema needs `additionalProperties` set to `false`, and unsupported schema features return a 400 error.